**Q: Is External Storage in the Go SDK, and can I get notified when it breaks?**

A: Version 2.14.0 of the Anthropic Go SDK (anthropic-sdk-go), released on 2026-11-23, added External Storage to the Admin API beta, so it arrived as a beta feature. For notifications, the same release added webhook events for external storage failure and for external storage recovery, covering both the problem and its resolution. These are distinct from the webhook events for external key failure and recovery, which came earlier in version 2.11.0 (2026-11-17). For the storage events, depend on 2.14.0 or later.